**.NET: package, namespace, class?**

*Short version please. C#, Claude Models on Google Cloud (Anthropic managed). What do I add and what do I new up?*

Add the `Anthropic.GoogleCloud` package:

```bash
dotnet add package Anthropic.GoogleCloud
```

The namespace has the same name as the package, and the class is `AnthropicGoogleCloudClient`:

```csharp
using Anthropic.GoogleCloud;

var client = new AnthropicGoogleCloudClient();
```

Note the `Client` suffix on the C# class; Python and TypeScript call theirs `AnthropicGoogleCloud` without it. This client talks to the Anthropic-operated Claude API through your Google Cloud project, which is a different product from Claude on Vertex AI. It is in beta, so expect that status when you review dependencies, and install the latest release.